Data analyst Rosalind built a small tool that lists her broken notebooks and scripts. Each row has a button that should start a Claude coding session with the offending script already attached. The session opens, yet she can't get the attachment to work, and she has checked the path three times.

The path isn't necessarily the problem. The Claude Desktop deep link `claude://code/new`, which opens Claude Code in the desktop app, accepts an optional `file` parameter (an absolute path to a file to attach), but that parameter is not currently supported for Claude Code sessions.

Rosalind can build the button on the two parameters that do work. `folder` sets the working directory after she confirms it in a dialog, and `q` prefills the composer, where she can name the script in the text:

```
claude://code/new?q=Fix%20clean_data.py&folder=%2FUsers%2Fme%2Frepo
```

Both values are URL-encoded, as every parameter value must be.